A security architect likes scanners that give the same answer every time and worries that adding a language model means giving up that precision. Anthropic's case study on Semgrep describes a design that keeps both. Semgrep, a cybersecurity company that uses Claude in Amazon Bedrock, already had a fast, deterministic code analysis engine, one whose results follow from fixed rules. Its rule syntax is also LLM-friendly, meaning it suits large language models. The case study calls these two properties the perfect foundation for AI-powered AppSec, short for application security. The reasoning is that each part contributes something different: the engine retains the benefits of precise pattern matching, while AI adds the ability to understand code context.